During a design review, a clinician with an antibody background asks how human-like the new computer-designed binders are and whether patients' immune systems would react to them. Item B9 of Anthropic's binder-gauntlet skill, immunogenicity, sets out what can be said computationally.

If an HLA-II epitope predictor is available, the item reports predicted epitope density against reference proteins. If no such predictor is available, immunogenicity is listed under "not checked", in keeping with the skill's principle that a check not run has not been passed.

Her first question has no numerical answer, because the skill holds that "humanness" is undefined for de novo sequences. It names aggregation and epitope content as the computable levers, and it states that the real assessment of immunogenicity is done in vitro.